The head of a small marketing team is deciding whether to add a design tool to the team's AI agent, and she wants an inventory of what comes in the package before agreeing.

The Claude marketplace listing for the CoDesign plugin shows this under "What's included." First is the Codesign component, marked "Runs on your computer." Six skills, each described by when to use it or what it provides, appear alongside it:

- `animate` makes an existing CoDesign design move.
- `api` gives TypeScript signatures for the CE.SDK CreativeEngine.
- `brand` applies a brand kit or brand style to an existing design.
- `create` generates a new design from a prompt.
- `formats` is a reference for screen and print canvas formats.
- `guide` looks up CE.SDK Node.js reference docs, guides and configuration pages.

Three of them act on designs, and three serve as references.